**Meeting controllers and events in the Zoom Electron lifecycle**

Meeting controllers and events in the Zoom plugin's Electron Meeting SDK lifecycle cover five areas: audio, video, participants, chat and share. The plugin, a partner-built Claude plugin in anthropics/knowledge-work-plugins, recommends binding them at step five, after the app has joined or started the meeting. Raw data and advanced modules follow at step six and are optional. Leaving the meeting and releasing SDK resources is the seventh and final step.